A conference travel planner arranges flights and then lodging, and a malformed argument at either step breaks the itinerary. Strict tool use on the Claude API suits multistep agents like this one. Each tool definition gets `"strict": True`, which makes Claude's input follow that tool's JSON Schema, plus its own `input_schema`, `required` list and `"additionalProperties": False`. With the Python SDK and `claude-opus-5-6`:

```python
client = anthropic.Anthropic()
response = client.messages.create(
    model="claude-opus-5-6",
    max_tokens=1024,
    messages=[
        {
            "role": "user",
            "content": "Help me plan a trip from New York to Paris for 2 people, departing June 1, 2026",
        }
    ],
    tools=[
        {
            "name": "search_flights",
            "strict": True,
            "input_schema": {
                "type": "object",
                "properties": {
                    "origin": {"type": "string"},
                    "destination": {"type": "string"},
                    "departure_date": {"type": "string", "format": "date"},
                    "travelers": {"type": "integer", "enum": [1, 2, 3, 4, 5, 6]},
                },
                "required": ["origin", "destination", "departure_date"],
                "additionalProperties": False,
            },
        },
        {
            "name": "search_hotels",
            "strict": True,
            "input_schema": {
                "type": "object",
                "properties": {
                    "city": {"type": "string"},
                    "check_in": {"type": "string", "format": "date"},
                    "guests": {"type": "integer", "enum": [1, 2, 3, 4]},
                },
                "required": ["city", "check_in"],
                "additionalProperties": False,
            },
        },
    ],
)
```

When the stop reason is `tool_use`, each call's name is valid and its input follows that tool's schema.